**Reference briefing: environment variables of the Long-Horizon Coding Agent Demo**

The Long-Horizon Coding Agent Demo (GitHub repository `anthropics/riv2025-long-horizon-coding-agent-demo`) is an agent that builds full-stack apps from GitHub issues on AWS Bedrock AgentCore. It was built for AWS re:Invent 2025 and is now archived and unmaintained. Its ONBOARDING.md guide documents fourteen environment variables.

Six are required and not secret:

- `PROJECT_NAME` names the project to build (`canopy`).
- `BASE_BRANCH` is the branch holding the harness, the code that runs the agent (`main`).
- `CLAUDE_CODE_USE_BEDROCK` is set to `1` to use the Bedrock endpoint.
- `AWS_REGION` is `us-east-1`.
- `AGENT_RUNTIME_ID` identifies the AgentCore runtime.
- `EXECUTION_ROLE_ARN` is the IAM role for the container.

Two are secrets. `GITHUB_TOKEN` is required and is fetched from AWS Secrets Manager at runtime. `ANTHROPIC_API_KEY` is conditional: local runs need it, and runs on Bedrock do not.

Six are optional:

- `DEFAULT_MODEL` overrides the model ID.
- `PUSH_INTERVAL_SECONDS` sets how often commits are pushed and defaults to 300.
- `SCREENSHOT_INTERVAL_SECONDS` sets the screenshot capture interval.
- `SESSION_DURATION_HOURS` caps the session length.
- `CLAUDE_CODE_ENABLE_TELEMETRY` is set to `1` for OpenTelemetry (OTEL) telemetry.
- `AGENT_OBSERVABILITY_ENABLED` is set to `true` for AgentCore observability.

One warning applies to every addition. Running `make update-runtime-env` replaces all environment variables on the AgentCore runtime, so a variable missing from that Makefile target is silently wiped. This caused a cascade of failures, issues #5–#13, and the guide says always to add new variables to both the `launch` and `update-runtime-env` targets.